**`worktree has commits that are not pushed anywhere`**

`worktree has commits that are not pushed anywhere` was the entire refusal message that Claude Code gave, before v2.1.260, when a background session's delete was blocked by unpushed commits. Deleting again failed identically, so the user had to push the commits or remove the worktree by hand. Claude Code v2.1.260 made the message name the worktree's branch and the number of unpushed commits, and it let a second delete go through. That second delete discards the worktree and its commits. Agent view (`claude agents`), where background sessions are managed, is in research preview.